The choice of model, the system prompt and the tool list for Claude Managed Agents are defined on the agent, in the request that creates it. With the `managed-agents-2026-04-01` beta, a developer writes these settings at the outermost level of the JSON body sent to `POST /v1/agents`. Their field names are `model`, `system` and `tools`, as in this cURL request for a reviewer on `claude-opus-5-6`:

```bash
curl -X POST https://api.anthropic.com/v1/agents \
  -H "Content-Type: application/json" \
  -H "x-api-key: $ANTHROPIC_API_KEY" \
  -H "anthropic-version: 2026-10-21" \
  -H "anthropic-beta: managed-agents-2026-04-01" \
  -d '{
    "name": "Code Reviewer",
    "model": "claude-opus-5-6",
    "system": "You are a senior code reviewer. Be thorough and constructive.",
    "tools": [{"type": "agent_toolset_20260401", "default_config": {"permission_policy": {"type": "auto"}}, "configs": [{"name": "web_fetch", "enabled": false}, {"name": "web_search", "enabled": false}]}]
  }'
```